Oluwaseun runs his department's Claude Code plugin marketplace, and one of its plugins needs a logging plugin hosted in a company-wide marketplace. He has been telling users to install the logger by hand first, and he wants that step gone.

Claude Code doesn't install dependencies across marketplaces by default, but an allowlist lifts the restriction. Oluwaseun adds the target marketplace's name to `allowCrossMarketplaceDependenciesOn` in the root marketplace's `.claude-plugin/marketplace.json`. The root marketplace is the one that hosts the plugin the user is installing, which here is his own, so the shared marketplace is the name that goes on the list:

```json
{
  "name": "your-marketplace",
  "owner": { "name": "Your Org" },
  "allowCrossMarketplaceDependenciesOn": ["your-shared-marketplace"],
  "plugins": [
    {
      "name": "deploy-kit",
      "source": "./deploy-kit",
      "dependencies": [
        { "name": "audit-logger", "marketplace": "your-shared-marketplace" }
      ]
    }
  ]
}
```

This allows `deploy-kit` to depend on `audit-logger` from `your-shared-marketplace`.